**We have two apps calling Claude, and we'd like to try Enterprise Frontier Safeguards with just one of them. What's the way to do a partial rollout?**

Give the two apps separate workspaces. Enterprise Frontier Safeguards (EFS) is a beta form of Zero Data Retention for eligible organizations using Claude's most capable models, and on Claude Platform it reaches every request to every model in a workspace where it has taken effect. Two apps sharing one EFS workspace would therefore both be on EFS.

Set up EFS on one workspace and route the trial app there. The second app stays in a workspace without EFS. Routing follows the Developer API key or workspace ID that each app sends with its requests, so the trial app must send the one that belongs to the EFS workspace.